**Onboarding memo: keeping Claude's web tools on the right sites**

Welcome to the team. You will work on two integrations with Claude Platform, and both control where Claude's `web_search` and `web_fetch` tools may go. The control is a domain list. With `allowed_domains`, a tool can reach only the hosts you name. With `blocked_domains`, it can never reach the hosts you name.

Our chat feature calls the Messages API. There, the list is written straight onto the `web_search` or `web_fetch` tool in the request, so look at the request's tool definition when you need to change it.

Our background researcher runs on Managed Agents. Its lists sit on the `web_search` and `web_fetch` entries of the agent toolset, and three rules apply when you edit them. A list stops at 64 domains, every domain is written in ASCII, and anything listed for `web_fetch` has no path.

The two integrations also differ in maturity. Web domain restrictions have the status Available in the Messages API and the status Beta in Managed Agents. This is why the researcher's calls carry a beta header. Beta headers are how the Claude API gives developers access to experimental features and new model capabilities ahead of their arrival in the standard API. The one for Managed Agents is:

```
managed-agents-2026-04-01
```

Leave that header in place on the researcher, because domain restrictions through Managed Agents require it. Nothing equivalent is needed for this feature on the chat side: it is the only required beta header listed for web domain restrictions, and it applies to Managed Agents alone.